**Q: For a usage dashboard I planned to count web searches myself while parsing Claude's stream. Does the API already give me a number somewhere?**

It does. When a streamed Messages API response uses web search, the final `message_delta` event has a `usage` object with a `server_tool_use` entry, and `web_search_requests` inside it is the number of searches. This `usage` object comes from a `claude-opus-5-6` stream with one search:

```json
{"input_tokens":10682,"cache_creation_input_tokens":0,"cache_read_input_tokens":0,"output_tokens":510,"server_tool_use":{"web_search_requests":1}}
```

The same object reports `input_tokens`, `cache_creation_input_tokens`, `cache_read_input_tokens` and `output_tokens`, so your dashboard can record tokens and searches from one event. In that stream, the `usage` object in the opening `message_start` event has the token fields but no `server_tool_use` entry.